**Q: We manage the Claude Desktop on 3P Foundry config from the Enterprise Admin Console. Our developers use Claude Code in the terminal with their own Azure credentials, so the Entra ID settings don't affect them, correct?**

They can be affected. If developers sign in to your organization from Claude Code in the terminal, Claude Code 2.1.345 and later also signs them in with Entra ID. The exception is when `inferenceFoundryAuthFlow` is `broker` and you haven't allowed browser sign-in. Wherever Claude Code does sign developers in, their own Azure credentials and Microsoft Foundry keys don't sign model requests. Prepare in-app sign-in to your cloud provider before developers update to that version.